Builders working on long-running agents and defenders rethinking their security workflows are the people that one on-demand claude.com webinar aims to give practical takeaways to. Along with those takeaways, viewers get a live demo of the Recon Agent, which Outtake built on Claude. Presented by speakers from Anthropic and Outtake, the session is titled "Long Running Agents: How Outtake built a cyber investigator on Claude".